`write:plugins` illustrates a general rule for Enterprise Admin API keys: a write or delete scope excludes the read endpoints of its API. A key holding only `write:plugins` can upload versions and choose which one members are served, yet it cannot call the Plugins API read endpoints until `read:plugins` is selected too. The rule has a single exception, `write:ip_allowlist`, which reads as well as replaces the IP allowlist.